# Why work in a channel is easy to hand off

Claude Tag puts Claude in Slack as `@Claude`, and how easily a piece of solo work moves to a colleague depends on where it started. A one-to-one DM is the choice for personal tasks on your own connections, or for data that shouldn't run through a shared channel connection. Standing work, and anything you might later show someone or hand over, belongs in a channel of your own.

You create that channel in Slack and add Claude with `/invite @Claude`. Making it public is the recommended choice unless the work needs to be private, since teammates can then find and join what you're doing. The channel keeps its own memory under either setting.

Handoff rests on one rule: any member of the channel can steer a session by replying in its thread. Transferring a thread therefore comes down to giving the teammate access. You invite them to the channel, or, when the channel is public, you can share the thread link. The teammate continues from where the thread stands and has no need to mention @Claude again or restart the work.

A long thread is easier to pick up with a summary, which you request inside the thread itself:

```text
@Claude summarize this thread for Marta: what's been tried, what's decided, and what's still open.
```

The reply puts the state of the work into a single message. Everything that led to it remains above in the thread, so Marta can read the full history when she wants the detail behind a decision.